**Q: "Token-efficient tool use." Saw it in an old Claude changelog summary. Real thing? When?**

It was real. Anthropic released a token-efficient tool use implementation on February 24, 2025, and described its effect as improving overall performance when using tools with Claude. It arrived on a busy day for the Claude Platform: Claude Sonnet 3.7 launched, Claude Haiku 3.5 gained vision support, and three updated tool versions came out (`bash_20250124`, `text_editor_20250124` and `computer_20250124`). If you are matching your changelog summary to a date, February 24, 2025 is the one for token-efficient tool use.